An independent record label's Go service lets Claude publish a track to the label's storefront, and the owner wants the final say on each release. The service already runs on the Claude SDK tool runner (beta), the helper that calls the API, executes tool functions and returns their results to Claude. The developer would rather not rebuild it.

The check belongs inside the tool's run function, which in Go is the tool's handler. The handler first asks whether the owner approved. If she did, it publishes. If she didn't, it skips the action and returns a "user declined" result, which goes back to Claude like any other tool result. This gate works in every SDK that has the runner, and Go needs it because Go cannot take over a call from the loop.

For human-in-the-loop approval in general, the manual agentic loop is still the recommended design.